Someone who wants Claude to help with bookkeeping in QuickBooks begins in Plugins and runs a search for QuickBooks. The entry to select is Intuit QuickBooks, and clicking Add finishes the sequence. These are the steps Anthropic's Claude changelog describes for adding the Intuit QuickBooks plugin, which categorizes transactions, reconciles accounts and manages bills.